A data analysis assistant lets Claude write Python that the application runs. In the logs, the developer sees that a script printed a web address no user had mentioned, and Claude then fetched it.

The web fetch tool in the Claude Messages API treats client-side tool results as an allowed URL source by default, even when they echo text Claude produced. A code runner returns whatever the code prints, including any URL Claude put there. Naming that tool in an `"except"` filter under `url_sources`, the parameter controlling URL sources, stops its results from counting:

```json
{
  "tools": [
    {
      "type": "web_fetch_20260318",
      "name": "web_fetch",
      "url_sources": {
        "client_tool_results": {
          "type": "except",
          "tools": [{ "type": "tool_reference", "name": "run_code" }]
        }
      }
    },
    {
      "name": "run_code",
      "description": "Run Python code and return its output",
      "input_schema": {
        "type": "object",
        "properties": { "code": { "type": "string" } },
        "required": ["code"]
      }
    }
  ]
}
```

A URL seen only in `run_code` output now returns `url_not_in_prior_context`. The parameter also works with `web_fetch_20250910`, `web_fetch_20260209` and `web_fetch_20260309`.